Some apps that use signing in with Claude (beta) identify themselves with `client_id` alone, leaving out the client assertion and every other client authentication parameter. Such an app can still choose between a pushed authorization request (parameters in the body) and a standard authorization request (parameters in the query string). This client type is called a public client.